# Design note: separate controls for event level, content and ratings in Claude Desktop on 3P

Claude Desktop on 3P (third-party deployments) splits control over OpenTelemetry exports among several keys, and an administrator sets each one deliberately.

**Level of the app's own events.** `otlpDesktopLogLevel` (since 1.9255.0) is a threshold for events from the Claude Desktop application itself; tasks and Code sessions are separate from it. From quietest to most verbose the values are `off`, `error`, `warn`, `info` and `debug`, and leaving the key unset means `error`. One event ignores the threshold unless the level is `off`: `lam_vm_edr_extension_install_completed`, sent whenever the workspace VM reports that an endpoint security (EDR) package installed. The way to exclude it while keeping other events is a filter on its name.

**Content.** `otlpContentCapture` (since 1.15962.0) names the categories that reach the collector unredacted:

| Value | Content |
| - | - |
| `userPrompts` | What users type, plus Claude's responses |
| `assistantResponses` | Claude's responses |
| `toolDetails` | Tool inputs, for example a web search query |
| `toolContent` | Tool outputs, for example page text |
| `rawApiBodies` | Request and response bodies |

**Ratings.** `rateChatsEnabled` (since 20.10192.0) lets users rate responses in the Claude tab, exported as `custom3p_reply_rated`.

The keys interact in two places. Setting `otlpDesktopLogLevel` to `off` also takes away users' ability to rate Claude's responses, so a deployment that wants ratings needs `error` or a more verbose level, and will therefore receive the EDR event too. The content list, meanwhile, has no say over ratings: text that a user types in one is always sent.